**`budget_reached`: how a Managed Agents budget stops a session**

`budget_reached` is the stop reason that a Claude Managed Agents session reports when its session budget, an enforced spend cap, is hit. While the session runs, the platform adds up the token cost of each of its threads at public list prices. Once that running total reaches the cap, the session goes idle with this stop reason. If the cap is then raised, the work picks up from the point where it stopped. Budgets use the `managed-agents-2026-04-01` beta header.